The Agent Skill lifecycle for enterprises using Claude is an ordered sequence of six steps:

1. Plan
2. Create and review
3. Test
4. Deploy
5. Monitor
6. Iterate or deprecate

An Agent Skill is a directory holding `SKILL.md` and any bundled files. Review and testing come ahead of deployment, while monitoring and the choice between updating and retiring the Skill come after it.